`tool_info` has a narrow job in Inference hooks, a feature limited to Claude Enterprise organizations. Attached to each `tool_use` block in a tool call frame (the request listing Claude's tool calls for the AI security server), it reports who runs or provides the tool. What the tool can reach is outside its scope. The object below identifies a tool on an MCP server but says nothing about the data or systems that tool can access:

```json
{
  "type": "third_party",
  "toolset_name": "crm",
  "origin": "https://mcp.crm.example.com",
  "verified_origin": true
}
```